**Repetition in prompts, and what Claude's cache does with it**

Many applications send Claude mostly the same input again and again. Prompt caching lets the Claude API resume from a stored prefix, which reduces both processing time and cost for such input.

Conversation is the clearest case. Each turn resends the history, and caching lowers cost and latency most noticeably when long instructions or uploaded documents are involved. Tool-using agents repeat themselves in a similar way, since each step of a multi-call task or an iterative code change typically needs a fresh API call. Coding assistants gain in auto-complete and code base Q&A by holding relevant sections, or a summarized version of the code base, in the prompt. Reference material benefits as well: embedding an entire book, paper, documentation set or podcast transcript lets users ask it questions, and extensive lists of instructions, procedures and 20+ varied examples can take the place of the usual one or two.

For multi-turn work, automatic caching is the starting point because it manages the breakpoint, the position where the cache is written. In the Python SDK it is one top-level argument:

```python
client = anthropic.Anthropic()

response = client.messages.create(
    model="claude-opus-5-6",
    max_tokens=1024,
    cache_control={"type": "ephemeral"},
    system=instructions_and_codebase_summary,
    messages=conversation_so_far,
)
```

The two variables hold the application's stable text and its growing message list. When sections of a prompt change at different rates, explicit `cache_control` markers on individual blocks separate them. Under either approach, reusable content goes first in the prompt, and hit rates deserve regular review.